**Briefing: The May 19, 2026 Update to Claude Managed Agents**

*What was announced.* On May 19, 2026, Anthropic launched dreaming in Claude Managed Agents as a research preview. The same announcement made three more capabilities available to developers building with Managed Agents: outcomes, multiagent orchestration, and webhooks. Anthropic said that together these updates make agents more capable at handling complex tasks with minimal steering.

*Dreaming.* This is a process that runs on a schedule. It reviews agent sessions and memory stores, extracts patterns from them, and curates memories so that agents improve over time. How much control to keep is the developer's choice: dreaming can update memory automatically, or the developer can review changes before they land.

*Multiagent orchestration.* Some jobs hold too much work for a single agent to do well. For those, a lead agent breaks the job into pieces and delegates each piece to a specialist that has its own model, prompt, and tools. Anthropic illustrated this with an investigation run by a lead agent while subagents fan out through deploy history, error logs, metrics, and support tickets.

*Outcomes and webhooks.* An outcome is a rubric, written by the developer, that describes what success looks like. A developer can define one, let the agent run, and receive a webhook notification when the agent is done.

*Release status at the time.* As of the announcement, dreaming on the Claude Platform was in research preview, and developers had to request access to use it. Outcomes, multiagent orchestration, and memory were in public beta as part of Managed Agents.